A penny per million tokens read from the prompt cache is the Claude Haiku 5.5 rate for prompts up to 100,000 tokens; past that size the read rate is five cents. Writes follow the same split on that model: $0.125 (5-minute cache) and $0.20 (1-hour cache) per million tokens in the lower tier, $0.625 and $1 in the upper one. Ten cents per million for cache reads, with writes at $1.25 for the 5-minute cache and $2 for the 1-hour cache, identifies Claude Haiku 4.5.